The Jackson library handles JSON serialization and deserialization inside the Anthropic Java SDK. Two version numbers describe the relationship: 2.19.4 is the default dependency, and 2.13.4 or higher is the compatible range. Falling within that range does not shield a project from every defect, because older Jackson versions have bugs that can affect the SDK. The SDK doesn't work around all of them and expects users to upgrade Jackson for those.